A support lead named Tomás gets a card in a Slack thread, shown only to him, in which Claude offers to pull together the open customer complaints. Before clicking, he wants to know what his team will see either way.

The card is a Claude Tag private suggestion, and its two buttons have different visible results. Choosing **Yes, do it** turns the offer into Tomás's own request, and Claude begins the work in that thread. The card goes away, and a message that everyone in the thread can read announces that he accepted the suggestion and quotes its text. Accepting is therefore visible to the thread. Choosing **No thanks** removes the card, and Claude posts nothing at all, so declining adds no message to the conversation.